The settings screen of a chess-training app has a dropdown of models that can take part when a quick model asks a smarter one for a plan. Its author copied the 15 entries from a friend's project on Claude Platform on AWS, but her own app calls the Claude API, and she suspects that some names are missing.

Four are. For the advisor tool, in which an executor model consults an advisor model mid-generation, the Claude API lists 19 models. Fifteen match AWS: Claude Haiku 4.5 and 5.5; Sonnet 4.6, 5, 5.5 and 5.6; Opus 4.6, 4.7, 4.8, 5, 5.5 and 5.6; Fable 5, 5.1 and 5.2. The additions are Claude Mythos 5.2, Claude Mythos 5.1, Claude Mythos 5 and Claude Mythos Preview.

Those 19 apply equally to the Messages API and to Claude Managed Agents, and the feature is in beta on both.